Spend caps, seat tiers, an audit log, SCIM provisioning and single sign-on (SSO) are the five controls that Anthropic lists for administrators of its FedRAMP High offering. They sit in an admin portal that belongs to that product alone. The product, available to U.S. federal, state and local agencies and qualifying public sector organizations, is Claude for Government.